**Decision Guide: Rivet or Another Path for a Zoom Integration**

The Zoom plugin, a partner-built Claude plugin in anthropics/knowledge-work-plugins, includes a `rivet-sdk` skill with a routing guardrail for Zoom Rivet, a Node.js server framework for Zoom integrations. In the skill's view, Rivet speeds up server-side scaffolding but remains optional, so Claude is told to begin planning by asking: "Do you want Rivet SDK, or direct OAuth + REST without Rivet?"

The rest of the decision follows from what the user needs.

**A Node.js server combining Zoom auth, webhooks and API calls with minimal glue code.** This is the case for using Rivet.

**Only direct API calls from a backend that already exists.** Claude chains with the plugin's `rest-api` skill, which also covers API endpoint semantics and request payload details.

**Zoom Team Chat app cards or command behavior.** Claude chains with the `team-chat` skill, the plugin's reference for Team Chat app cards, commands and bot UX.

**An SDK embed, meaning the Meeting SDK or Video SDK client runtime.** Claude routes the work to the `meeting-sdk` or `video-sdk` skill.

Two further chains apply. Questions of OAuth architecture and grant selection go to the `oauth` skill, while Video SDK API-specific behavior and BYOS context belong to `video-sdk`. For operations, the `rivet-sdk` skill points to its own `RUNBOOK.md`, a 5-minute preflight and debugging checklist.